To show that Anthropic has verified a plugin developer's identity, the Claude plugin marketplace on claude.com uses a developer tier called "Verified". One plugin that carries this tier is Document Skills, whose listing includes skills such as canvas-design and claude-api. Someone browsing that listing can therefore tell that Document Skills comes from a developer whose identity has been verified by Anthropic.